Cache write costs that appear each time an agent's old tool results are dropped have a simple cause: the cached prompt prefix has been invalidated, and a new one must be written. Subsequent requests are able to reuse that fresh prefix. This is a known trade-off of `clear_tool_uses_20250919`, the tool-result clearing edit that the Claude API offers under the beta `context-management-2025-06-27`, and it applies to every firing of the edit, not only the first.